**Unenumerated skills and `skills/get`**

Unenumerated skills are skills that a host application has never seen in a `skills/list` result, which may be empty or partial. The host guidelines of SEP-2640 (Model Context Protocol Skills Extension, created 2026-04-23) say hosts should accept their URIs anyway. A call to the `read_skill` loading tool with an unknown server and URI pair triggers `skills/get`, which returns the same entry a listing would have carried. The skill then enters the registry and is verified and approved on the same terms as a listed one. A server that does not serve the URI as a skill replies with an error.